**Briefing for an engineering lead: structured outputs at a glance**

A lead approving structured outputs for several teams usually wants to know what the feature is for, where it runs, which models have it and what is stored. On Claude Platform, structured outputs make Claude's responses follow a schema so that code can parse them.

*Where it fits.* Teams reach for it to extract data from text or images, to sort content into categories, to generate structured reports and to format API responses.

*Where it runs.* The status is stable everywhere it is offered. That means the Claude API, Microsoft Foundry, Claude Platform on AWS, Amazon Bedrock, Amazon Bedrock (bedrock-runtime), and Claude Models on Google Cloud, whether Anthropic managed or Google managed.

*Which models have it.* Among Fable models, support covers `claude-fable-5`, `claude-fable-5-1` and `claude-fable-5-2`. The Mythos family contributes `claude-mythos-preview`, `claude-mythos-5`, `claude-mythos-5-1` and `claude-mythos-5-2`. Haiku has two entries, `claude-haiku-4-5-20251001` and `claude-haiku-5-5`. Sonnet has four: `claude-sonnet-4-6`, `claude-sonnet-5`, `claude-sonnet-5-5` and `claude-sonnet-5-6`. Opus has the most, with `claude-opus-4-5-20251101`, `claude-opus-4-6`, `claude-opus-4-7`, `claude-opus-4-8`, `claude-opus-5`, `claude-opus-5-5` and `claude-opus-5-6`.

*What is stored.* Eligibility for Zero Data Retention (ZDR) is qualified, with restrictions that apply to Covered Models. Neither prompts nor Claude's outputs are stored. The JSON schema is the one item cached, and it is kept for up to 24 hours since last use. Strict tool use, which is `strict: true` on tools, runs through the same grammar pipeline and falls under the same terms.